On Amazon Bedrock, the endpoint called `bedrock-runtime` serves the InvokeModel API and the Converse API. Claude Haiku 4.5, a legacy Haiku model released on October 15, 2025, is available through it. Requests on this endpoint identify the model with a Bedrock-style ID, which for Claude Haiku 4.5 is `global.anthropic.claude-haiku-4-5-20251001-v1:0`. Anthropic's platform list for the model shows `bedrock-runtime` as its own entry, separate from the plain Amazon Bedrock entry, which uses a different model ID.